**Q: We load nested JSON orders into Snowflake. How do I reach the fields inside, and how do I get one row per line item?**

The sql-queries skill in Anthropic's knowledge-work-plugins Data Analyst plugin shows semi-structured data in Snowflake's VARIANT type being read with colon paths followed by a `::` cast, or with `PARSE_JSON` and `GET_PATH`:

```sql
data:customer:name::STRING
data:items[0]:price::NUMBER
PARSE_JSON('{"key": "value"}')
GET_PATH(variant_col, 'path.to.key')
```

To expand a nested array into rows, use `LATERAL FLATTEN` with an alias. Each element's fields are then read through that alias's `value`, as in `item.value:name::STRING`:

```sql
SELECT
    t.id,
    item.value:name::STRING as item_name,
    item.value:qty::NUMBER as quantity
FROM my_table t,
LATERAL FLATTEN(input => t.data:items) item
```